A developer at a marketing agency wants to collect the best campaign briefs that colleagues wrote with Claude Enterprise. He pulls the organization's event log, finds plenty of entries saying that chats were created, and cannot find a word of what anyone typed.

That log is the Compliance API Activity Feed, and it holds no prompt text or model responses. It records who did what and when: authentication, chat creation, file uploads, project changes, administrative actions, and similar resource events.

Message bodies and file contents come from the Compliance API's chat, message, and file endpoints. Calling them takes a Compliance Access Key, which the primary owner or an organization owner creates in claude.ai, carrying the `read:compliance_user_data` scope. He can keep the feed for tracking when chats and uploads happened, and fetch the briefs themselves through those content endpoints.